**Q: I'm new to Claude Models on Google Cloud (Anthropic managed). I assumed I'd grab an Anthropic API key to create user profiles for my customers. Which key do I use?**

None: this platform doesn't use an API key for that. You authenticate with Google Cloud credentials, and the user profiles, which represent your end customers, are created in your organization on Claude Models on Google Cloud (Anthropic managed) itself. Two routes are available for the calls. One is the latest version of the SDK client for Claude Models on Google Cloud (Anthropic managed). The other is the organization-level base URL. Profiles created in that organization need no linking step before you send their IDs in the `anthropic-user-profile-id` header.